**Design note: how AI Fluency for Scientists builds in checking**

AI Fluency for Scientists, a Claude Academy course in beta, asks learners to test AI output at several points.

Two of its three learning outcomes concern verification. Learners practice asking for answers they can check, with code, assumptions and sources on display, and they learn to hand off a whole workflow and test whether the result can be trusted. The remaining outcome is getting help with the analysis of sensitive data without sharing that data.

The course opens with "Lay the groundwork," followed by "Give AI the context and goals it needs" and "Build good habits for working with AI." The last three of its six parts are "Learn to work agentically," "Find the edge of Claude's evolving capabilities," and "Set benchmarks for the progress that matters to you."

**Checking a delegated workflow.** A chat needs you at every step, so the time savings last only as long as you are there. Agentic work hands the entire workflow to the AI, and "Learn to work agentically" pairs that handover with knowing whether to trust what comes back. It yields a skill that has been tested and does part of your work the way you would, plus an agent that reports weekly on your field.

**Checking a new model.** Public scores for new models reveal little about your own tasks. The final part therefore has you build a personal, repeatable benchmark, so that you can tell in minutes whether a newly released model is better at your work. It also has you decide in advance what you will do when that happens.